A small operations console at an animation studio shows the state of the environments and memory stores behind its Claude Managed Agents. To stay current, a background loop fetches everything repeatedly and compares it with the previous result, though most rounds find no change.

Webhooks, notifications that the platform sends to an application when an event occurs, can replace that loop. On July 22, 2026, webhooks for Claude Managed Agents were extended to the environment and memory store lifecycle, with seven event types:

- four `environment.*` event types
- three `memory_store.*` event types

With them, an application reacts to lifecycle changes without polling. The studio's developer handles both families in the webhook receiver, updating the environment panel for `environment.*` events and the memory panel for `memory_store.*` events, and then retires the comparison loop.